**My plugin's agent in Claude Code gets dispatched far more than I want. How do I rein it in?**

For an agent that triggers too often, the plugin-dev agent triggering guide points to two likely causes. One is trigger scenarios, the situations that the agent file lists as reasons to invoke it, that are too generic or that overlap with other agents. The other is a `description:` field in the frontmatter that never says when NOT to use the agent. The recommended fix is to narrow the scenarios. If that isn't enough and an exclusion is needed, the guide says to add a "Do not invoke when..." line to `description:`.